`claude plugin install` is the shell command that installs a Claude Code plugin without starting a session. It takes the plugin name and the marketplace, the catalog the plugin comes from, joined by `@`:

```shell
claude plugin install <plugin>@<marketplace>
```

The in-session counterpart starts with a slash and is typed at the Claude Code prompt:

```text
/plugin install <plugin>@<marketplace>
```